Starting a fresh Claude API project on Fable involves choosing among three served versions. The oldest, Claude Fable 5, uses `claude-fable-5`, and the one after it, Claude Fable 5.1, uses `claude-fable-5-1`. Both remain available, which suits code already built on them, but neither is the recommended starting point for something new. For new work the preferred version is Claude Fable 5.2, and its model ID is `claude-fable-5-2`.